A consultant advises a ten-person design studio, a regional distributor and a multinational insurer. He notices that his clients differ in their enthusiasm for AI agents and wants to know whether company size tracks with the difference.

The 2026 State of AI Agents Report has figures by segment. It asked decision makers at director level and above, using only off-the-shelf AI agents, how optimistic they were about the role agents would play at their organization in 2026. Among startups and small and mid-sized businesses (SMBs), 78% were very optimistic and 22% somewhat optimistic. Among enterprises, the split was 64% and 36%. Mid-market respondents were the most reserved, at 38% very optimistic and 53% somewhat optimistic. Strong optimism therefore did not rise steadily with size: it was highest at the smallest companies and lowest in the middle segment.